A recipe-import app works in simple demos and then breaks on real cooking blogs. The culprit is one Python line carried over from a prototype:

```python
call = next(b for b in response.content if b.type == "tool_use")
```

That line picks up only the first call. With the browser use tool (`browser_toolset_20260801` in the Claude Messages API), one assistant turn can contain a single `tool_use` block or several, for instance `navigate` followed by `read_page`. Any calls beyond the first are never run or answered, and the API rejects a next request in which a call lacks its result. The fix is to go through all of `response.content`:

```python
calls = [
    block for block in response.content
    if block.type == "tool_use" and block.toolset_name == "browser"
]
```

The app then runs `calls` sequentially in that order and returns one `tool_result` for each.